A 3D-printing shop's assistant starts a slow slicing job and keeps chatting with the customer while it runs. The chat hits its size cutoff before the job reports back, and the developer's code is ready to restart from a summary at once.

That restart has a catch. With threshold compaction (beta) on a message thread, an append-only Claude Messages API conversation, the way forward is a new thread that begins with the `compaction` block holding the summary. When async tools are in use, a tool call can still be running at that point, and the new thread can't accept its later results. The slicing result would have nowhere to go.

The developer should check for unfinished async calls before restarting. Threads take the `compact_20260112` edit with `pause_after_compaction: true` and no `instructions`, on the Claude API, Claude Platform on AWS, and Claude in Microsoft Foundry.